**Q: We turned on a redact setting in our Claude Code self-hosted Agent Proxy at some point after installing it. Now we want to return to the version we first installed. The setting stays in our config, so values keep getting redacted, correct?**

You can't count on that. An older proxy can ignore a redact setting and send the real values, even though the setting is still configured. While a redact setting is on, don't roll the Agent Proxy back to a version from before you set it. That rules out your original version here, so pick a rollback target no older than the version that was running when you set it. The target must also be one that Anthropic still offers for download.